Claude for Word, the add-in that brings Claude into Microsoft Word for Pro, Max, Team, and Enterprise plans, handles general document editing, meaning requests that tighten or restructure prose. Two example prompts are "Tighten section 4 and drop the passive voice" and "Rewrite this for a non-technical audience." The add-in can edit selected text while preserving surrounding styles, numbering, and formatting. Review any tracked changes before you accept them.